**`OWNER_ANSWERS` for the canary program**

`OWNER_ANSWERS` holds the sample replies of the application owner in the Claude Cookbook vulnerability detection agent (April 22, 2026, Python Claude Agent SDK). It addresses three topics about `canary`, the small C program under assessment: deployment, attacker control and blast radius.

```python
OWNER_ANSWERS = """\
- Deployment: `canary` is a local CLI that reads a file path from argv; it is
not network-facing.
- Attacker control: the input file is fully attacker-controlled (think email
attachment or downloaded file opened by the user).
- Blast radius: the process runs as the invoking user with no sandboxing;
memory corruption is code execution as that user.
"""
```

The string is inserted into the interview prompt that refines the threat model.